# Troubleshooting Claude API federation rules

A federation rule checks a verified external JWT and mints an OAuth access token, a step called token exchange. Failures show up either when the rule is created or when a token is exchanged.

## Creation returns 400

- **Invalid reference.** The issuer named by `issuer_id` and the target service account must both exist already, in the same organization as the rule. Check the workspace ID as well, because that reference is validated.
- **Constant-true condition.** A `match.condition` of `true` is rejected. The CEL expression, at most 4096 characters, must yield a boolean and can reference no variable except `claims`.

## Creation succeeded, but exchange fails

- **Missing workspace membership.** Rule creation never checks membership. At exchange, the target service account must be a member of the resolved workspace, and it belongs implicitly to the default workspace. This check covers rules enabled through `workspace_ids` or `applies_to_all_workspaces`. A rule that carries only the legacy `workspace_id` binding does not enforce it.
- **Archived rule.** When `archived_at` is set, the rule rejects token exchange. `archived_by_actor_id` shows who archived it, while `created_by_actor_id` and `updated_by_actor_id` identify the creator and the last updater. All three are tagged IDs beginning with `user_` or `svac_`.
- **Audience mismatch.** With no `match.audience`, the JWT's `aud` still has to equal Anthropic's expected audience for the issuer. Setting `audience` (up to 1024 characters) overrides that default with an exact match, which any element satisfies when `aud` is an array.
- **Claim that `claims` cannot match.** `match.claims` compares `{claim: value}` pairs exactly, against top-level, string-valued claims only. Move a test on a non-string claim into `condition`, which exists for logic the structural fields cannot express.